Anthropic's clinical-trial-protocol skill, kept in the anthropics/healthcare repository on GitHub, includes an acceptable compliance threshold in its guidance for protocol Section 6.5, Study Intervention Compliance. It states that compliance of at least 80% with the study intervention is typically expected. The skill uses the same figure to define an analysis group: the per-protocol population consists of participants with ≥80% compliance.